Nothing failed when a bookkeeping agent moved from Claude Opus 4.8 to Claude Opus 5.6. Still, accountants say the side panel that explained each ledger lookup has gone mostly quiet.

Claude Opus 5, Opus 4.8, 4.7, 4.6, 4.5, 4.1 and Claude Sonnet 5 return all text between tool calls in `text` blocks, so a panel built on them reads only those. Claude Opus 5.6 puts any such text longer than a sentence or two into `thinking` blocks, which are empty by default. The request succeeds, no error is raised, and only short remarks reach the panel.

The fix has two parts. Set `display` inside `thinking` to `"updates"` (beta, header `thinking-display-updates-2026-08-18`) or `"summarized"`. Then render non-empty `thinking` blocks in order with `text` blocks. The panel will show summaries, not the model's original wording.